Priya runs a small developer-tools company and wants a site where people can browse Model Context Protocol (MCP) servers, rate them and see whether each one passed a security scan. She doesn't want to collect a server list by hand.

What she is describing is an MCP Registry aggregator. An aggregator is a downstream consumer of the MCP Registry: it takes the registry's server listings and adds value on top. A server marketplace with user ratings and security scanning is a typical example, so her plan fits the role directly. The registry supplies the server metadata, and her site contributes the ratings and scan results.

She should plan around one caveat. The MCP Registry is currently in preview, and breaking changes or data resets may occur before general availability. Problems can be reported at `https://github.com/modelcontextprotocol/registry/issues`.